**A coworker's Claude Code shows the git branch and model under the input box. Mine shows nothing like that. How do I get it, and could anything block it?**

Your coworker has configured `statusLine`. This Claude Code setting runs a command you supply and renders the result as a status line beneath the prompt, typically with context such as the model, cost, or git branch. The key has no value by default, which is why you have no status line.

You can define it in a user, project, local, or managed settings file. Two conditions restrict which value is used: if `allowManagedHooksOnly` is on, or if `disableAllHooks` is set somewhere other than managed settings, Claude Code runs only the `statusLine` value from managed settings (the ones your organization deploys). In either case a command in your own files won't run.